**Budgeting requests when automating plugin management**

Ten requests per minute is the tightest budget a Claude Enterprise organization faces when automating plugins. It applies to marketplace validation, which checks marketplace content before you connect it, and both validation endpoints share it. Each validation also counts as a read, and both checks run before the body is read. Reads, which otherwise means all `GET` endpoints, get 300 per minute. A budget of 60 per minute covers creating plugins or versions, served-version changes, deletions, setting or removing installation settings, and marketplace updates. These are the per-organization rate limits of the Plugins API.